`client.beta.agents.versions.list` lists the versions of a Managed Agents agent. It belongs to the beta namespace of the Anthropic Python SDK, takes `agent_id` as its first argument, and accepts further keyword parameters (`**params`). The request is GET /v1/agents/{agent_id}/versions. It returns `SyncPageCursor[BetaManagedAgentsAgent]`, the same type that `client.beta.agents.list` returns. Here `client` is the SDK client.

```python
versions = client.beta.agents.versions.list(agent_id)
# returns SyncPageCursor[BetaManagedAgentsAgent]
```